**Q: Can I rearrange the parts of a Business Pulse report, say by moving the sales pipeline to the top? I'm using Anthropic's Small Business plugin.**

Not if the report follows its template. The business-pulse skill in the Small Business plugin, published in the anthropics/knowledge-work-plugins GitHub repository, has a reference file called `output_template.md` that sets the exact structure every pulse must follow. Its instruction is blunt: "Do not reorder sections." A part of the report may be left out only if its connector (the link to an outside tool that supplies the data) returned no data. In that case the whole part is dropped, because the template says never to leave an empty header.